**Five mistaken beliefs about async tools on the Claude Messages API**

With async tools, an application answers a slow call with a running result (`status: "running"`), sends a late result for the same call afterward, and declares a wait tool that Claude calls when it has nothing else to do or say.

**"Input tokens cover only what my application sent."** The API adds brief text of its own to running results and to late results, and it counts toward input tokens. For late results, each line of your output adds one or two tokens, so a 1,000-line build log gains 1,000 to 2,000.

**"Everything the API inserts is counted as input."** One piece is not. When the wait tool is in `tools`, the API might add a short paragraph to the system prompt. That paragraph takes up part of the context window without counting toward input tokens.

**"My code has to produce or read that inserted text."** It does neither.

**"A result that mentions the call's reference must be real."** The added text gives every async call a short reference meant only for Claude. It differs from the call's `id`, and applications don't send or parse it. Because it can surface in Claude's responses or thinking, your users or anyone else who reads those can learn it, so seeing it is no proof of a real result.

**"A send-to-user tool guarantees that reports arrive."** A tool that sends the user a message, together with the text that Anthropic recommends for answering a `wait` call, raises the likelihood that your application receives Claude's reply or report. Claude remains able to write text and then call `wait`. The recommended wait-answer text also helps less on Claude Fable 5 than on the other models.